By Thursday, an account executive at a cybersecurity vendor has forty unread customer emails, a meeting to arrange, three calls she never recorded in the CRM and no clear picture of her week.

The "Your day" group in Anthropic's Sales plugin, in the GitHub repository anthropics/knowledge-work-plugins, has a skill for each chore. `inbox-sweep` sorts unread customer emails by priority and drafts replies. `schedule-meeting` finds a time, drafts the invite, books it on her calendar and logs it to the CRM. For the missing calls, `log-activity` logs a call, meeting or email to the right account, opportunity and contact. `end-of-day` closes out the day with calls processed, the CRM current, commitments captured and tomorrow's top three. At the week's end, `weekly-wrap` summarizes what closed, moved and slipped, and what's on deck Monday.